A graduate student in neurobiology keeps two windows open all day. She searches a journal site in one, copies paragraphs from papers, and pastes them into Claude in the other so that Claude has real research text to work with. The copying is slow, and she often picks the wrong passage.

The Scholar Gateway connector by Wiley replaces that routine. It is an integration for Claude that provides authenticated access to the most relevant snippets of scientific research papers, which Claude can then use in the conversation. Scholar Gateway relies on Claude's ability to use remote connectors. Access is tied to a Wiley subscription: as an individual user, she opens Settings > Connectors, clicks "Connect", and authenticates with her Wiley account. Scholar Gateway is in beta and currently covers Wiley content only.